**A delta is a delta, right? My logging helper in the Anthropic Python SDK reads one attribute from every streamed delta, and I'd like to keep it that way with compaction enabled.**

One attribute won't cover both. When threshold compaction (beta `compact-2026-01-12`, edit type `compact_20260112`) is active on a Claude Messages API stream, the conversation summary comes in a `compaction_delta`, which holds it in `delta.content`. Ordinary reply text comes in a `text_delta`, which holds it in `delta.text`. Check `delta.type` before picking the field. The `or ''` below keeps `len()` working when `content` is empty or `None`.

```python
if event.type == "content_block_delta":
    delta = event.delta
    if delta.type == "compaction_delta":
        print(f"summary length: {len(delta.content or '')}")
    elif delta.type == "text_delta":
        print(delta.text, end="", flush=True)
```